Amara's company keeps its plugin catalog on a git server other than GitHub. She drafted a configuration entry by pasting the clone address from her notes, complete with `amara@` in front of the host name.

Every plugin marketplace entry for Claude Desktop on 3P requires a `source` field, which says where the `marketplace.json` catalog lives:

- `"github"`, with `repo` written as `owner/name`
- `"git"`, for another git host
- `"url"`, for a marketplace hosted over HTTPS

The `url` field holds either the HTTPS clone URL or the address of `marketplace.json`. It must leave out credentials, any query string, and any `user@` before the host name. Amara therefore chooses `"git"` and strips her username:

```json
{
  "source": "git",
  "url": "https://git.acme.example.com/it/claude-plugins.git",
  "credentialKind": "userGit"
}
```

Authentication is set separately, through `credentialKind`.